After years of command-line tools, Bashir, a site reliability engineer, answers every prompt by reflex with a single letter. In Claude Code, permission and confirmation dialogs default to Enter for confirm and Escape for decline, and his fingers keep missing.

He can add the letters through the keybindings file. Running `/keybindings` creates or opens `~/.claude/keybindings.json`, where a `Confirmation` block maps each letter to an action:

```json
{
  "bindings": [
    {
      "context": "Confirmation",
      "bindings": {
        "y": "confirm:yes",
        "n": "confirm:no"
      }
    }
  ]
}
```

Typing is unaffected: while a text field has focus, `y` and `n` still go in as ordinary letters. One side effect deserves his attention, though. Dialogs use `confirm:yes` and `confirm:no` to accept and cancel generally, so the two letters also act on dialogs that never show them as keys.